**Settings that must be on the device before Claude Desktop contacts a bootstrap server**

Claude Desktop may have to go through a network proxy before it can fetch anything from an organization's bootstrap server, so proxy settings can't arrive in that server's response. They come from device management or the local configuration file, under the names `egressProxyUrl` and `egressProxyPacUrl`. Two other keys are also out of the server's reach. One must be in an MDM profile specifically: `disableWslSessions`. The other is taken from the device only: `deploymentMode`.